To tell whether a segment of Zoom RTMS speech-to-text is finalized, check `is_final`, which is true in that case. The same transcript message identifies the speaker through `user_id` and `user_name`, carries the words in `text`, and includes a `timestamp`. Transcripts share their format with in-meeting chat: both are JSON text. The RTMS media-types reference in the partner-built Zoom plugin for Claude gives their content type as 5, named MEDIA_CONTENT_TYPE_TEXT.